**Where is the result after `client.messages.parse`?**

*I'm using structured outputs in the Claude Python SDK, passing a Pydantic model as `output_format`. I assumed I'd have to dig the JSON text out of the response and decode it myself. Is that the way?*

You can skip that step. When you call `client.messages.parse(...)` with `output_format` set to a Pydantic model, the parsed result is available on the response as `parsed_output`:

```python
import anthropic
from pydantic import BaseModel


class Invoice(BaseModel):
    invoice_number: str
    date: str


client = anthropic.Anthropic()
response = client.messages.parse(
    model="claude-opus-5-6",
    max_tokens=4096,
    output_format=Invoice,
    messages=[
        {
            "role": "user",
            "content": "Extract invoice data from: Invoice #12345, Date: 2024-01-15",
        }
    ],
)

print(response.parsed_output)
```

Structured outputs make Claude's reply follow the schema you sent, here the `Invoice` model, and `response.parsed_output` is the attribute to read in your code.